Staff at an event-ticketing company want to approve certain browser actions from a chat window, where a reply may take a while. The developer wonders how the agent can wait for an answer and then proceed or stop.

The `confirm` callable in the beta browser toolset of Anthropic's Python and TypeScript SDKs covers this. The toolset passes Claude's browser calls to a driver you supply, and `confirm` receives a `BetaConfirmContext` describing each call about to run. Return `True` (TypeScript: `true`) to run it, or `False` (TypeScript: `false`) to refuse it. In TypeScript the callable can be async and return `Promise<boolean>`:

```typescript
import type { BetaConfirmContext } from "@anthropic-ai/sdk/helpers/beta/toolsets";

const confirm = async (ctx: BetaConfirmContext): Promise<boolean> => {
  if (ctx.member !== "file_upload" && ctx.member !== "javascript_exec") return true;
  return askUser(describe(ctx));
};
```

`askUser` posts to the chat. `describe` is your function that shows the member, URL and input, with characters outside printable ASCII escaped.